Someone who wants to learn how to collaborate with AI and someone who wants to understand how AI is able to work with them are asking two different questions. Claude Academy points the first person to the AI Fluency Framework, known as the 4D Framework. The second question is the topic of the Claude Academy course named AI Capabilities and Limitations.